# Worked example: finding the minimum Bedrock SDK version for a feature list

A team is building a TypeScript assistant on Amazon Bedrock with Anthropic's `@anthropic-ai/bedrock-sdk`. The assistant must accept images, call tools through helpers, use structured outputs, operate a browser, and run on the model `claude-sonnet-5-5`. The team matches each requirement to the release that added it.

**Messages and images.** Image inputs were added in version 0.8.0 and the Messages API in version 0.9.0, both on 2024-03-04. The `beta.messages.create()` method was recorded as new in both 0.11.0 (2024-10-22) and 0.21.0 (2025-05-09), so the team cautiously counts the later one. Running minimum: 0.21.0.

**Tools.** Tool support dates from 0.10.0 (2024-05-30), and the `toolRunner` helpers from 0.25.0 (2025-09-17). Running minimum: 0.25.0.

**Structured outputs.** Version 0.26.0 (2025-11-14) added support for the structured outputs beta. Running minimum: 0.26.0.

**Streaming.** The team also wants lazy parsing of partial tool JSON input in streams, which came in 0.31.0 (2026-06-18). Running minimum: 0.31.0.

**Browser operation.** The browser use and computer use toolsets were added in 0.33.0 (2026-08-19), the release that reported the Files and Skills APIs as generally available. Running minimum: 0.33.0.

**Model.** Version 0.34.0 (2026-09-28) added `claude-sonnet-5-5`. Final minimum: 0.34.0.

Before upgrading, the team checks its older model references. Version 0.24.0 (2025-08-05) removed older deprecated models, and version 0.30.0 (2026-06-05) marked Claude Opus 4.1 as deprecated.